A script that checks Claude Desktop's migration to Claude Enterprise on Windows has up to three folders to consider. The general location is `%APPDATA%\Claude\`. Installs made with the MSIX installer from Anthropic use `%LOCALAPPDATA%\Packages\Claude_pzs8sxrjxfjjc\LocalCache\Roaming\Claude\`, or `%LOCALAPPDATA%\Claude-Data\claude_pzs8sxrjxfjjc\` where Claude has moved its data out of the package. The other platforms have one folder each, `~/.config/Claude/` on Linux and `~/Library/Application Support/Claude/` on macOS. In each case the file to read, written by version 4.16336.0 and later, is `history-import-status.json`.